Fable and Mythos coverage for streaming thinking summaries totals seven models on the Claude API. The feature shows a summary of Claude's thinking as it arrives, followed by the answer. Three Fable IDs are supported: `claude-fable-5`, `claude-fable-5-1` and `claude-fable-5-2`. Mythos has four supported IDs, which are `claude-mythos-5`, `claude-mythos-5-1`, `claude-mythos-5-2` and `claude-mythos-preview`.